**Q: What working guidelines does Claude get for the intake stage of the clinical-trial-protocol skill?**

The initialization step of the clinical-trial-protocol skill, in Anthropic's anthropics/healthcare repository, closes with six notes for Claude. Two concern the conversation: be friendly and conversational when collecting information, and ask clarifying questions if the user provides incomplete information. Three concern the metadata written to `waypoints/intervention_metadata.json`: keep `intervention_id`, the identifier generated from the device or drug name, filesystem-safe with no spaces or special characters; validate that required fields are not empty; and write clean, formatted JSON with proper indentation. The last note concerns wording. Because the skill covers both medical devices and drugs, Claude is told to handle each kind of intervention appropriately and with the right terminology.